A general counsel reviewing her department's tools asks which part of the process spots a problem, which part explains it, and which part actually writes new language.

The `regulatory-legal` (Regulatory Counsel) plugin in Anthropic's anthropics/claude-for-legal repository divides this into three jobs. Gap-surfacer finds the gap between a regulation and a policy. Policy-diff names what needs to change. The policy-redraft skill then takes the next step and produces a marked-up redraft of the affected policy section.

The skill describes that redraft as "small, specific, flagged". It is addressed to the policy owner, who receives it as a first draft to review. For her purposes, the drafting step starts from a gap that has already been identified and ends with a proposal for the owner.